An agent that takes turn after turn with Claude accumulates tokens, because each turn of the growing conversation adds to the total. An app whose requests carry an increasing number of files sees its token count rise as well. The ceiling both are approaching is the limit of the context window, the space where Claude receives conversation turns, documents and search results.